**Reopen Closed Session (Claude Code VS Code extension)**

Reopen Closed Session brings back the Claude session tab you last closed in the Claude Code VS Code extension. The shortcut is `Cmd+Shift+T` on Mac and `Ctrl+Shift+T` on Windows and Linux. There is one exception: if the last tab you closed was a file, the shortcut reopens that file instead of a Claude session.